Querying a million-row SQL database through a self-built MCP server is the sort of capability that, according to Nayid Orozco, once needed dedicated engineering support. In Kenya, a team without software engineering backgrounds built such a server on their own. Orozco gave the example in Anthropic's Q&A about Claude at the humanitarian organization Prosper Global, and the people involved were members of its JobTech Alliance team.